An asset manager is preparing a developer's laptop for a new hire. A colleague already ran Claude Code's `claude purge` command and marked the machine as clean. She isn't sure that is enough.

It isn't, because the purge leaves data that can contain session content:

* **Background session folders in `~/.claude/jobs/`.** Each is removed with the command below, where `<id>` is the folder's name. If Claude Code refuses to delete the session, the folder remains.

  ```bash
  claude rm <id>
  ```
* **The Claude Desktop data folder and Cowork data.** These need their own check.
* **Other paths**, such as pasted text in `~/.claude/paste-cache/`.

Checking these places suits a computer that stays with the same developer. To clear a computer completely, as she needs before reassigning this laptop, she wipes it with the organization's device management tool.